A recipe-planning startup keeps a spreadsheet of projected Claude API costs. Its TypeScript backend sends one large nutrition reference with every request, and the engineer has typed a single "reuse discount" percentage into one cell. That cell feeds the rows for both `claude-opus-5-6` and `claude-fable-5-2`.

The shared cell is the flaw. The saving comes from prompt caching, enabled with `cache_control: { type: "ephemeral" }` on `client.messages.create`, where later requests read the cached portion at a lower price. The price of that cache read differs by model, so no single discount figure holds for all models. A rule of thumb such as "about 90% cheaper" cannot be assumed for every one.

The spreadsheet needs a cache read price per model row. Each row should also keep the first request at full cost and apply the cache read price only to the cached portion.